To avoid breaking the prompt cache, the team behind an online store's support bot has been pasting new rules into the shopper's next message, with a prefix like "NOTE TO ASSISTANT: a sale has started." The cache survives, but the rule travels as ordinary user text.

A mid-conversation system message in the Claude Messages API gives the team both properties. On a supported model such as claude-haiku-5-5, appending a `{"role": "system"}` message to `messages` leaves the cached prefix (the earlier part of the prompt that prompt caching stores) as it was, so the next request still reads it from cache. The new rule is also applied as a system instruction rather than as something the user typed.

```json
{"role": "system", "content": [{"type": "text", "text": "A sale has started. Mention it when relevant."}]}
```

The message goes where the rule becomes relevant, subject to the placement rules for such messages.